**`next_page` and `page`: cursor pagination for spend limit increase requests**

`next_page` is a response field of the Claude API's beta organization endpoint List Spend Limit Increase Requests (`GET /v1/organizations/spend_limit_increase_requests`), and its value is a string or null. A string value is an opaque cursor, meaning a token to send back unchanged. Passing it in the optional `page` query parameter fetches the next page. Here `$NEXT_PAGE` holds the value from the previous response:

```bash
curl -G https://api.anthropic.com/v1/organizations/spend_limit_increase_requests \
    --data-urlencode "page=$NEXT_PAGE" \
    -H 'anthropic-version: 2026-10-21' \
    -H "Authorization: Bearer $ANTHROPIC_API_KEY"
```